Two Claude Tag tasks depend on roles other than Claude Tag admin. To install the Claude GitHub App, you need someone who is an owner of the GitHub organization. To change session retention, you need an Owner of the Claude organization or a member whose custom role has **Privacy** set to **Can manage**; the setting is **Retention period for Claude Tag sessions**. On the Enterprise plan, holding the **Claude Tag Admin** permission alone is enough for neither task.